Local Law 144 is the New York City entry in the AI Governance Currency Watch, the list of fast-moving AI laws in Anthropic's AI Governance plugin (anthropics/claude-for-legal). The file marks it as in force as of May 2026 and summarizes its requirement as an annual bias audit for AEDT, the file's abbreviation for the tools covered, when used in hiring or promotion. For verification it names the NYC DCWP.